**Writing a runbook for key revocation**

*I'm drafting our on-call runbook and described revoking the customer-managed key as "instantly stops traffic and wipes the data." A reviewer flagged it. What should it say for Claude Platform?*

Both halves are wrong. Provided the key has taken effect on the workspace, requests start failing up to an hour after you revoke or disable it, so some can still succeed in that window. Within about an hour of disabling the key, Anthropic can no longer decrypt the data it protects.

Nothing is wiped: revoking or disabling the key doesn't delete data, and it doesn't undo reads that already happened. The runbook should also note that a small set of records stays outside your key.